A rise in Pass@10 from roughly 87% to 92% meant that the correct code chunk landed in the top ten results for more of the 248 test queries. The exact scores, recorded in the Claude Cookbook's contextual retrieval guide of September 13, 2024, were Pass@5 88.12%, Pass@10 92.34% and Pass@20 94.29%, all measured on a codebase dataset. One change to the basic retrieval pipeline produced the gain: embedding each chunk along with a description written by Claude, the method called contextual embeddings.